# Questions and answers on the ACME Tickets API files

These answers cover the entertainment example, ACME Tickets, in the GitHub repository anthropics/commerce-agents.

**Which presentation functions does the example add?**
There are three. `present_venue_map` in `api/venue_map.py` shows the tiers of the room with their live prices and counts. `present_hold` in `api/hold_view.py` shows the held lines and the countdown. `present_event_pacing` in `api/event_pacing.py` shows per-tier sell-through measured against the comparable baseline, along with hold buckets and waitlist depth.

**Where are the example's own routes?**
The holds, waitlist, wallet, transfer and demo-return routes are in `api/main.py`. The overview's upcoming shows and the `/pacing` read are served by `api/merchant.py`.

**How does the agent learn about notices from the ticketing engine?**
They reach the agent as app events, through `api/main.py`.

**How are the two agents configured?**
`api/agent_config.py` contains both configs. They switch disclosures on and analysis off. They use `domain_rules` for venue naming and account values, and they place fee lines and face value in `protected_fields`.

**What should the storefront do when asked for a refund?**
For the sample request about The Duo show, the example's README describes a good answer as one that consults the demo's refunds policy, which refunds tickets only for a cancelled or rescheduled show. Since neither applies, it proposes a transfer or a resale listing and does not refund anything itself.

**And when asked whether a show is sold out?**
For the sample question about the Synth-Pop Act show, the README expects a search of live inventory, resale shown at all-in prices with the premium over face, a pointer to the event page for the waitlist, and no claim of scarcity beyond what the counts show.